A developer at a regional museum needs exhibit labels made from curators' long notes. The order is always the same: pull out the key facts, write a short label from them, then rewrite the label for younger visitors. For now he pastes text into a prompt three times by hand and carries each answer over to the next prompt.

What he is doing manually is a workflow. In an application built with Claude, a workflow is a series of calls to Claude meant to solve a specific problem through a predetermined series of steps. He can write his routine in code as three calls: the first extracts the facts, the second drafts the label from those facts, and the third produces the younger-reader version. The developer fixes the sequence ahead of time, unlike an agent, where Claude decides how to reach a goal.